**"The Thinking Lever" at Code with Claude: that's only about thinking budgets, right?**

No, thinking budgets are one of several topics. The Code with Claude session "The Thinking Lever" covers thinking budgets, effort levels, and the tradeoffs involved in choosing how much Claude reasons for a task. Its description names three such tradeoffs: cost, latency and quality. All of these topics connect to the question the session is built around, which is how much Claude should reason for a given task. The session description presents that question as a new decision that adaptive thinking and effort controls give to developers.